Memory stores in Claude Managed Agents have a restriction on Claude Platform on AWS that depends on the session's environment. Sessions on cloud environments attach memory stores as usual. A session on a self-hosted environment cannot attach them, and one that includes a memory store is rejected at creation. First-party Claude Managed Agents has no such split, since sessions on cloud and self-hosted environments can both attach memory stores there.